**Configuration flags on `claude agents`**

`claude agents` opens agent view, Claude Code's research preview screen for dispatching and managing background sessions. It accepts the same configuration flags as `claude` for loading settings, plugins, MCP servers, and additional directories. Three flags apply to agent view itself: `--settings`, `--setting-sources`, and `--plugin-dir`. Every configuration flag, those three included, is passed through to the sessions you dispatch from the view, so a plugin or MCP server loaded this way is available in those sessions.